Mireille, a freelance backend developer, has deployed the cloud infrastructure for her fork and now has to get the agent's container into AWS. She is working from Anthropic's Long-Horizon Coding Agent demo (GitHub repo `anthropics/riv2025-long-horizon-coding-agent-demo`), built for AWS re:Invent 2025 and now archived and unmaintained. The deployment checklist for new forks in its LEARNINGS.md builds and pushes the Docker image in three steps: log in to ECR, build, then push.

```bash
aws ecr get-login-password --region <REGION> | docker login ...
docker build --platform linux/arm64 -t <ECR_URI>:latest .
docker push <ECR_URI>:latest
```

`<REGION>` stands for her target AWS region, such as `us-east-1`. `<ECR_URI>` is the URI of her ECR repository, which `make show-config` prints. The build and the push both use the `latest` tag on that URI.